# Decision guide: which base should a new Claude Code worktree use?

Each worktree that Claude Code creates (a separate working directory on its own branch) has to start from some commit. The `worktree.baseRef` setting controls that choice. Pick by what the new session needs to see.

| The session needs | Use |
|---|---|
| A clean tree matching the remote's default branch, usually `main` | `"fresh"`, the default |
| Your unpushed commits | `"head"` |
| A specific existing branch | Create the worktree with git directly |

## Choose `"fresh"` for independent work

Nothing needs configuring. Claude Code keeps `origin/HEAD` current by fetching the default branch whenever the repository has gone 24 hours without a fetch. The result isn't always the latest remote commit, though:

- A fetch that fails or times out leaves the worktree on the locally cached ref. A fetch counts as failed when git or ssh would ask for a password, a key passphrase, or confirmation of a new SSH host, because it never waits for terminal input.
- With no remote configured, or with `origin/HEAD` neither cached nor fetchable, the base becomes your current local `HEAD`.

## Choose `"head"` to build on local commits

Add this to your Claude Code settings:

```json
{
  "worktree": {
    "baseRef": "head"
  }
}
```

New worktrees then branch from the local `HEAD`. When you are already inside a worktree, the value resolves to that worktree's `HEAD`.

## Don't put a branch name in the setting

`"fresh"` and `"head"` are the only accepted values, so a name like `"release"` can't go in `worktree.baseRef`. Starting from a particular existing branch is done by creating the worktree with git yourself.